Repos that run CI validation on a Claude plugin marketplace are required to fix the CLI at a specific version and leave the upgrades to renovate or dependabot. Relying on `latest` is not the intended setup; it exists as the default purely as a fallback. In the `validate-plugins` action from anthropics/claude-plugins-community, the pinned version goes in the `claude-cli-version` input.